# Decision guide: matching a Zoom Probe SDK symptom to its likely cause

The Zoom plugin's Probe SDK runbook (`skills/probe-sdk/RUNBOOK.md` in Anthropic's knowledge-work-plugins repository) pairs a set of quick probes, which are brief observable checks, with a fast decision tree that points from a symptom to a cause.

Begin with the four quick probes:

1. Does the permissions prompt appear and resolve as expected?
2. Does the devices list include the expected microphone, speaker and camera?
3. Does the video diagnostic render to the selected target?
4. Does the network diagnostic emit stats and a final report?

When something goes wrong, find the symptom in the decision tree:

| Symptom | Where the runbook points |
|---|---|
| No media diagnostics | Permissions denied, or an insecure context |
| Video diagnostics fail | Renderer/target mismatch, or an unsupported renderer type |
| Network diagnostic incomplete | Timeout, domain or config mismatch |
| Report schema mismatch | Version drift between the docs and the installed package |

The last row connects to a broader warning. The runbook says Probe SDK API and option naming can drift by version, and that names should be validated against the current Probe SDK reference. It singles out renderer option naming and report field names as things to re-check on upgrades, and it says browser compatibility assumptions should be re-checked against current docs. If a video failure or an unexpected report shape shows up after a package upgrade, those two sets of names are the ones the runbook tells you to revisit.